Pods for a job-board's résumé summarizer run on Kubernetes, and the team wants them to have their own identity for calling the Claude API through Workload Identity Federation. The cluster has SPIRE, which issues identities according to registration entries. For pods, an entry typically selects on namespace and Kubernetes service account:

```bash
# Replace NODE_UID with the node's UID:
#   kubectl get node <node-name> -o jsonpath='{.metadata.uid}'
spire-server entry create \
  -spiffeID spiffe://prod.example.com/ns/inference/sa/worker \
  -parentID spiffe://prod.example.com/spire/agent/k8s_psat/prod-cluster/NODE_UID \
  -selector k8s:ns:inference \
  -selector k8s:sa:worker
```

The two selectors describe pods in namespace `inference` using service account `worker`, and `-spiffeID` is the identity they receive. One limit applies: this `parentID` is the auto-generated agent ID of a single node. Since the summarizer can be scheduled anywhere in the cluster, the team should parent the entry to a node alias, which matches workloads on every node.